Identifying errors is the first step in fine-tuning Claude for legal summarization. Fine-tuning means training Claude on a custom dataset, and it is currently available only through Amazon Bedrock. In this opening step you collect instances where Claude's summaries are inadequate. Typical shortcomings to look for include missing critical legal details, misunderstanding context, and using inappropriate legal terminology. The instances gathered here become the basis for the training dataset that is curated in the following step.